To rule out app-layer interference when an embed has login or origin trouble, a developer can reproduce the problem on a minimal, embed-only page. Alongside that test, the allowed domain configuration should be compared with the production origin for an exact match, `origin` usage and `postMessage` contract assumptions validated, and a hosted environment's iframe, sandbox and CSP restrictions inspected. This is the answer pattern that the Zoom plugin for Claude recommends for Zoom Contact Center Smart Embed.